**Q: Once I finish the student course, I'm "AI fluent" and done, right?**

Not in the sense of having nothing left to learn. The AI Fluency for Students course on Claude Academy describes AI Fluency as a journey of continuous learning and ethical development. The description covers two kinds of growth: continuing to learn, and continuing to develop ethically.

Lesson 5, "Being the human in the loop," reflects this view. One of its learning goals is to build a framework for continued growth in AI Fluency, and it recommends regular reflection on your AI practice so that you keep growing and stay aligned with your values.